An agency that builds restaurant-ordering assistants authenticates Terraform with a Claude API key that isn't tied to any single workspace. The developer wonders how Terraform could know where to create each agent, having learned that the credential normally settles this.

That rule is right in general: on the Claude API, the Anthropic Terraform provider (`anthropics/anthropic`, in beta) takes the workspace from the credential. From provider 0.2.0 there is an exception that fits this case. An API key that isn't scoped to a workspace acts in whichever workspace `workspace_id` names:

```hcl
provider "anthropic" {
  organization_id = var.organization_id
  workspace_id    = var.workspace_id
}
```

Both variables must be declared. The exception needs provider 0.2.0 or later and an unscoped API key, and it does not cover Admin API keys.